Claude's tab group in Claude in Chrome is a designated group of browser tabs that Claude works in. Tabs that are already open, such as product pages, can be dragged into it, and a banner highlights the group where Claude is active. Claude can read and work across all the tabs in that group simultaneously, so no tab-switching is required. Claude in Chrome is a browser extension available to paid plan subscribers.